**Q: I'm new to this API. To get a Claude Tag Bundle, do I put its name in the URL, or something else?**

The URL takes the Bundle's identifier. In the Claude API's beta Get Bundle endpoint, `GET /v1/organizations/claude_tag/bundles/{bundle_id}`, the path parameter `bundle_id` is a string holding that identifier, and it starts with `capp_`. The prefix gives you a quick check: a value that doesn't begin with `capp_` isn't a Bundle identifier. The `display_name` is a separate field that comes back in the response. A Bundle, in case the term is new too, is a named set of access that Claude can use in a Slack channel or a Slack workspace.